A public library tags its backlog of scanned pamphlets by submitting many requests together through `messages.batches.create()`. Its design notes require low randomness so that the tags stay repeatable. On the `anthropic` Python SDK 1.x, the type checker underlines one key in each request, yet the job still runs.

Both observations are correct. In 1.x, `temperature`, `top_p` and `top_k` were dropped from the TypedDict that describes each batch request's `params`, so a type checker complains, but the SDK forwards the key at runtime. The library pins Claude Sonnet 4.6, which accepts the setting, and sends API version `2023-06-01`, so the key can stay:

```python
params = {
    "model": "claude-sonnet-4-6",
    "max_tokens": 256,
    "messages": [{"role": "user", "content": "Tag this pamphlet: ..."}],
    "temperature": 0.2,
}
```

Forwarding does not mean acceptance. Claude Opus 4.7 and later answer such a request with a 400, and API version `2026-10-21` rejects the key on every model.